`agentmail-toolkit` is one of six components in AgentMail, the Claude marketplace plugin that gives an agent its own email address. It adds AgentMail tools to agent frameworks with the AgentMail Toolkit, in either TypeScript or Python. The listing says to use it for Vercel AI SDK, LangChain, OpenAI Agents SDK, LiveKit Agents, or MCP adapters.